Resuming an interrupted eval of a Claude app skips any case and repetition that already has a row in `results.jsonl`. Logging an unscorable attempt in that file therefore blocks it from ever being re-run, and it also blames the model for an infrastructure problem. Grader crashes, tool exceptions, wall-clock timeouts, API errors that outlast retries and responses served by the wrong model all need another home. The `/claude-api build-eval` workflow sends them to a sidecar named `errors.jsonl`, which leaves the `(case, rep)` slot open.